**Customer-managed encryption keys and Claude Tag Bundles**

A customer-managed encryption key (CMEK) affects what an organization can do to a Bundle through the Claude Tag API, a beta that only Claude Enterprise organizations can use. Two situations need to be kept apart: using a key, and possibly having one.

An organization that *uses* CMEK can't add repositories, plugins, credentials, or domain entries. An attempt gets one of three answers: `403` `compliance_configuration_restricted`, `400` `cmek_operation_unsupported`, or `400` `cmek_not_ruled_out`. Refusals can also reach requests that add nothing. Replacing a repository or plugin list with a shorter one can return `403`, and so can deleting a credential or domain entry. Any request at all, even a read, can come back as a `403` that carries no `error_code`.

An organization that is *approved* for CMEK, or whose setup leaves Anthropic unable to rule out such a key, has a simpler pattern. Additions return `400` `cmek_not_ruled_out`, and requests that only remove are allowed.

Because codes are shared, a code alone doesn't identify the situation. `cmek_not_ruled_out` can come from either group. `compliance_configuration_restricted` is also the response for an organization with a restricted compliance configuration, such as zero data retention, which receives it on every `POST`, including a replacement that merely shortens a list.

Credentials and domain entries have one further rule. Editing an existing one is judged as an addition, even if the edit tightens or blocks access. A CMEK-approved organization that tries to narrow a domain entry therefore gets `cmek_not_ruled_out`, while deleting that entry is not prevented.